**With "Your own server certificate" on a Claude Enterprise MCP tunnel, the CA key never enters the cluster. So why can't I issue from a CA that other teams also use?**

The risk in this option is impersonation. The tunnel trusts the certificate authority (CA) that you add to it. If someone holds a connect token for the tunnel and can also obtain a certificate for your tunnel domain from that CA, that person can pose as your proxy, the `mcp-proxy` component that routes to your MCP servers. With a shared CA, anyone able to get such a certificate from it has half of what the attack needs. Dedicate the CA to the tunnel, even though its key lives outside the deployment.